**Keeping payroll flags separate and forecasts honest**

Each flagged anomaly in a payroll run affects a person's pay, so the owner decides on every issue for every person separately instead of approving a bundle. Money that overdue-invoice reminders may bring in has not landed yet, so it is shown as projected and never promised as collected. Claude receives both instructions from plan-payroll, the skill in Anthropic's Small Business plugin that forecasts cash, drafts reminders and stages the run.